When a model's reply does not fit its type, Anthropic's Rust SDK treats that as an error, and when a reply is put back into a request it goes in unchanged. A helper may clean up, guess or repair only if its documentation says that it does. Costs are made explicit as well: cloning or buffering must be mentioned in the item's docs, and the caller asks for a cost at the call. The example that the anthropic-sdk-rust `CLAUDE.md` gives for such a call is `accumulate()`.